**Region codes `us`, `eu`, `sg` and `global`**

The region codes in Google-managed project data controls, a Claude API beta for Claude on Google Cloud's Agent Platform, determine which key and bucket apply, since both are set per region. A request's region follows the Google endpoint it is sent to:

- `us`: the US multi-region endpoint and the regional endpoint of every location whose name starts with `us-`.
- `eu`: the EU multi-region endpoint and the regional endpoint of every location whose name starts with `europe-`.
- `sg`: the `asia-southeast1` regional endpoint.
- `global`: the global endpoint, wherever Google serves the request.

Anthropic may add regions.